**Briefing: What Crunched's Founders Say About Tailoring and Claude**

*Company.* Crunched makes an AI Excel analyst for power users in investment banking, private equity and consulting. Philip Borge and Michael Sakowski built it after spending 10,000+ hours in Excel at McKinsey's private equity practice. Both are quoted in Anthropic's customer case study on the company.

*Borge on the company's aim.* Borge, the CEO and co-founder, said, "We're fundamentally changing how power users work in Excel." He described the method as automating all grunt work, addressing one pain point at a time, and tailoring Crunched to the specific needs of each firm.

*Sakowski on Anthropic's contribution.* Co-founder Sakowski connected that tailoring to Anthropic. In his words, "Anthropic allowed us to be more specific in the workflows we tailor to, delivering higher time savings."

*Common thread.* The two statements both center on specificity. Borge spoke of fitting the product to individual firms, while Sakowski spoke of fitting it to individual workflows and attributed higher time savings to that precision.

*Reported result with Claude Opus 4.5.* The case study stated that Claude Opus 4.5 let Crunched enable economically useful analyses that had been cost-prohibitive, meaning valuable but too expensive given the time and capacity limits of a deal. It added that this pattern extended across project and deal types.